**Q: I killed a long multiagent run on the Claude API halfway through, and restarting dozens of subagents is painful. Is there a pattern for resuming?**

Yes. The orchestration-mode example, a session mode that fans work out to parallel subagents, makes the fan-out idempotent with a content-addressed journal: a local JSON file whose keys are the SHA-256 hashes of subagent prompts. The Python version checks it before dispatching anything:

```python
key = hashlib.sha256(prompt.encode()).hexdigest()
cached = _load_journal().get(key)
if cached is not None:
    return cached
```

`_load_journal()` reads that JSON file into a dict. On a hit, the recorded result comes back and no subagent is launched. On a miss, the subagent runs and its result is saved. Rerun after an interruption and only subtasks that never completed are computed again. Matching is on the exact prompt text.